An exit code of 0 says nothing about whether a Claude Security scan turned up findings, since findings leave that code unchanged. It means only that the scan completed or had nothing to scan. A code of 1 signals an incomplete scan, and a code of 2 signals that none was started. These are the exit codes of `claude-security --tui`, which also prints a summary and the report file paths after the user quits the view.